A site reliability lead named Tomás has two tools receiving trace data from the same Claude workspace: an old collector and a new one. He wants to switch off the old feed but worries that his new dashboards will go dark too.

They won't. In the Claude API, each such feed is a telemetry destination, a place the API sends the spans of the workspaces it covers. When Tomás calls the Delete a Telemetry Destination endpoint (`DELETE /v1/organizations/telemetry_destinations/{destination_id}`) with the old collector's ID, the API stops sending spans to that destination. The spans of the workspaces it covered still go to the other destinations that cover those workspaces. Since his new collector's destination covers the same workspace, it keeps receiving spans. The deleted destination itself can't be restored afterwards.